Knowing that a Claude feature is eligible for zero data retention or HIPAA readiness is only part of the picture, because the eligibility is stated for particular endpoints. With citations, where Claude's claims come back linked to supporting text from supplied documents, both statuses are Eligible, although Covered Models face restrictions under zero data retention. Exactly one endpoint is named as applicable to these statuses: `/v1/messages`.